Plain talking-head UGC is the default transition style in the QuickDesign skill's UGC video pipeline, meant for service explainers, creator selfie content and casual reviews. Every segment uses a single reference image, with no image edits and no angle changes. Segment 1's audio goes to segments 2..N through `--reference-audio` to lock the voice. Each prompt describes its own action beat, and the skill says Seedance 2.0's natural variation in gesture, gaze and micro-pose is enough to make the cuts feel intentional.